Henrik maintains a shared repository and is careful about what he adds to his tools. He wants to look over a Claude Code add-on, and decide whether it belongs to him alone or to the whole team, before anything gets installed.

The way to get that review is to run `/plugin install` in a Claude Code terminal session with the plugin's name alone, leaving off the marketplace:

```text
/plugin install commit-commands
```

He must not pick an entry from the suggestion list, because on Claude Code v2.1.339 or later that installs at user scope with no confirmation. The name alone opens the plugin's details pane, where he reads what it adds and then chooses user, project, or local scope. If several of his marketplaces list a plugin with that name, the **Marketplace** row in the pane shows which one he is looking at.